To learn where their instincts with AI are strongest and where room to grow remains, educators look back at the questions they answered while running a task in Part II, noting which drew the most writing and which was hardest. With the completed output in hand, they also review the part each competency (Delegation, Description, Discernment, Diligence) played and the points where they looped back or changed course. Claude Academy's AI Fluency for K-12 Educators course sets this reflection as Part III, "Debrief," of its end-to-end 4D workflow exercise.